**A Claude Code plugin update that skipped its dependencies**

A plugin update in Claude Code can end with a `still unresolved` list followed by `Dependencies are not installed while non-essential traffic is turned off.` In that case the update brought in none of the dependencies. Work through the list and run `claude plugin install <dep>@<marketplace>` in your shell for every name on it. The cause is that `CLAUDE_CODE_DISABLE_NONESSENTIAL_TRAFFIC` is set.